**Briefing: Anthropic's webinar on Claude Fable 5 and model orchestration**

**What it is.** "Building on the Claude Platform: Claude Fable 5 and model orchestration patterns" is an Anthropic webinar that is available on demand. Its purpose is to give developers a framework for two linked questions: how to use Claude Fable as an advisor, and when to delegate work out to other models. Model orchestration here means arranging several models so that each handles part of a job.

**Who presents it.** The featured speakers are Brad Abrams, a Product Manager at Anthropic, and Jeremy Hadfield of Applied AI at Anthropic. Both are introduced as members of Anthropic's Technical Staff.

**Who it is for.** Anthropic names three audiences:

- Heads of AI
- Platform engineering and architecture leaders who own model strategy and internal evals
- Developers building agents and orchestration on the API

**What it covers first.** The session opens with evals, meaning evaluations that test how a model performs. Attendees learn to build an eval suite from their own tasks, scoped to that work and designed to survive model upgrades. The suite then has a practical job, which is deciding which work moves to Claude Fable 5.

**What it shows.** After the eval material, the speakers walk through the advisor strategy, in which Fable 5 sets the strategy for a smaller model that does the work. Viewers see how that pattern runs on the Claude Platform, together with eval results on two measures: intelligence and cost.